**Storing `sub`: a logged-in browser isn't enough**

`sub` is the ID token claim that Sign in with Claude (beta) gives an app to identify a user, and the account holding it is the one that person enters on later sign-ins. Don't write it to an account merely because the browser is currently logged in there. A logged-in user adding Claude as a login is a separate case, and its sign-in starts from a form instead of a link.